# Code review: the `upstreams` block of a production Claude apps gateway

The author wants per-developer spend attribution in a company-run proxy that fronts Amazon Bedrock, and submitted this part of `gateway.yaml`:

```yaml
upstreams:
  - provider: anthropic
    auth:
      api_key: ${PROXY_KEY}
    forward_user_identity: true
  - provider: bedrock
    region: us-east-1
    auth:
      aws_access_key_id: ${AWS_AKID}
      aws_secret_access_key: ${AWS_SK}
    forward_user_identity: true
```

**Blocking: the first entry has no `base_url`.** It falls back to the Anthropic API, and the gateway refuses to start when `forward_user_identity` is combined with that default. The option sends developer emails to whatever server `base_url` names, so it belongs only on a proxy we operate.

**Blocking: the Bedrock entry can't take this key.** The gateway exits at startup with `Unrecognized key(s) in object: 'forward_user_identity'`. A proxy in front of Bedrock is listed as `provider: anthropic`. Please confirm ours translates requests for Bedrock, because the gateway sends it the Anthropic Messages format.

**Change requested: AWS credentials.** Explicit keys are valid in `auth:`, as are `aws_session_token`, a Bedrock API bearer token in `aws_bearer_token`, and the `AWS_ACCESS_KEY_ID`, `AWS_SECRET_ACCESS_KEY`, and `AWS_SESSION_TOKEN` environment variables. These two values are baked into our container image, though, and in production the gateway pod should have an IAM role instead.

Suggested version:

```yaml
upstreams:
  - provider: anthropic
    base_url: https://upstream-gateway.internal.example.com
    auth:
      api_key: ${PROXY_KEY}
    forward_user_identity: true
  - provider: bedrock
    region: us-east-1
    auth: {}
```